**Q: If I save a shop in Competitor Shop Tracker for Etsy, I can take it off my list later, right? I don't want to be stuck watching a shop that I've lost interest in.**

Yes, you can. Stopping is one of three actions handled by `follow-competitor-shops`, a skill (named task) in the Competitor Shop Tracker for Etsy plugin in the Claude marketplace. The plugin's listing says that the skill saves Etsy shops to follow, shows the followed shops with their latest public figures, or stops following one. It is meant for when a seller wants to track, monitor or watch a competitor shop. The same skill therefore covers adding a shop, checking on it and removing it.